**Weird one: since I added a 20,000-token task budget, Claude Opus 5.6 keeps backing out of my long coding job or stopping with half a result. Should I rewrite my prompt?**

Raise the budget first. A task budget (`task_budget`, beta in the Claude Messages API) tells Claude how many tokens it has for the whole agentic loop, and one that is clearly too small can produce refusal-like behavior. For a multihour agentic coding task, 20,000 tokens is such a case.

Given an insufficient budget, Claude Opus 5.6 and other supported models might decline the task, scope it down aggressively, or stop early with a partial result instead of starting work they can't complete. When unexpected refusals or premature stops begin after you set a budget, increase it before debugging other parameters.